More than 20–50 Claude skills enabled at once is the level at which Anthropic's guide to building skills says to evaluate the setup, if skills seem slow or responses have degraded. Having too many active together is one of the causes it lists for that symptom. The remedies are to enable skills selectively and to consider "packs" for related capabilities, advice that the guide groups under "Reduce enabled skills."